**Q: My Claude eval finished and I've got a pile of JSON. I was going to whip up a little HTML index page to browse it. Any reason not to?**

Skip the hand-rolled index, because the claude-api skill has two report builders in `shared/evals/report/`: `build-report.mjs`, the full viewer, and `build-report-lite.mjs`, the lighter one. Both read the same flow directory, `.claude/hillclimb/<flow>/` in your project, where the eval's variant directories live, and both write the same `trajectory/scores.tsv`. Which one you run depends on what is on disk in the extracted skill directory: take the full builder if it's there and the lite builder otherwise. Either runs with `node` or `bun`.